Effort `xhigh` or `max` on Claude Opus 5 cannot be paired with thinking turned off; the Claude API answers that combination with a 400. A PHP developer who hits this error has two exits: bring the effort down to `high` or below, or let thinking run. The argument that triggers the conflict in the Anthropic PHP SDK is the `disabled` type of `thinking:`.

```php
// Claude Opus 5: accepted at effort high or lower, 400 at xhigh or max
thinking: ['type' => 'disabled'],
```